**Which events make up a thinking block when I stream a Claude response?**

*First time turning on thinking with streaming. I handle `text_delta` fine, but I'm not sure what else will come through.*

Expect two more delta types, both inside `content_block_delta` events on the Claude Messages API. First, `thinking_delta` events carry the text of the block's `thinking` field:

```sse
event: content_block_delta
data: {"type": "content_block_delta", "index": 0, "delta": {"type": "thinking_delta", "thinking": "I need to find the GCD of 1071 and 462 using the Euclidean algorithm.\n\n1071 = 2 × 462 + 147"}}
```

Then, just before `content_block_stop`, a `signature_delta` delivers the `signature`, which the API uses to verify the block's integrity:

```sse
event: content_block_delta
data: {"type": "content_block_delta", "index": 0, "delta": {"type": "signature_delta", "signature": "EqQBCgIYAhIM1gbcDa9GJwZA2b3hGgxBdjrkzLoky3dl1pkiMOYds..."}}
```

How much text the `thinking_delta` events hold depends on the thinking display setting. With `"omitted"`, they hold none.